**Q: AdWhispr Ads: can I try it free? Do I need API keys? What should I type first?**

A free tier is included with the AdWhispr Ads plugin for Claude, and there are no API keys to manage. Its marketplace listing suggests two starter prompts. The first is a research question: "Who has the best ads in my niche?" The second is a launch request: "Launch a Google Search campaign for my store at $20/day." Launching campaigns involves connecting your own ad account once via OAuth, and the listing says each campaign is created paused until you explicitly resume it.